**`EnvironmentWorker` and `handle_item()` inside a sandbox (Python)**

`EnvironmentWorker`, imported from `anthropic.lib.environments`, runs a self-hosted Claude Managed Agents (beta) session from inside its sandbox. It takes an `AsyncAnthropic()` client that has no credential of its own. Called with no arguments, `handle_item()` reads the `ANTHROPIC_*` variables forwarded into the sandbox and authenticates with `ANTHROPIC_WORK_SECRET`, the per-session secret. This minimal version omits stop-signal handling:

```python
import asyncio
from anthropic import AsyncAnthropic
from anthropic.lib.environments import EnvironmentWorker


async def main() -> None:
    async with AsyncAnthropic() as client:
        worker = EnvironmentWorker(client, workdir="/workspace")
        await worker.handle_item()


asyncio.run(main())
```